**Two questions that settle how to redeem a refusal's token**

First ask whether any tool executed on the server before Claude refused, then ask whether the request fixed an output format or forced a tool. A yes followed by a no means the retry must append the refusal's assistant content and continue from it. Two yes answers mean that neither appending nor resending the original body is accepted, so the token is unusable and should be discarded. These rules belong to fallback credit, a Claude Platform beta turned on with `fallback-credit-2026-07-01`.